**The harness effect in Claude Sonnet 5 code review**

A harness effect is a change in measured results that comes from the prompts and scaffolding around a model rather than from the model's ability. It is the likely explanation when a code-review harness tuned for an earlier model initially shows lower recall, the share of real bugs that get reported, on Claude Sonnet 5. The model's underlying bug-finding ability has improved. Precision, the share of reported findings that are correct, typically goes up, while the recall number can still fall.